`fallbacks` may take a different value from one request of a message thread to the next, but its presence can't change. On the Claude API, a message thread (beta server-stored conversation, header `message-threads-2026-08-12`) either sends this server-side fallback field on every request or never sends it. Introducing it on a continue request of a thread created without it returns a 400 `thread_fingerprint_mismatch`, and so does omitting it from a thread created with it. To switch fallback on or off, start a new thread.